**Q: How can I sanity check that Claude's text narration of a deck holds up without the original PDF?**

Ask questions against the narration alone, as the Claude Cookbook does. Its text-only prompt gives Claude a role (an expert financial analyst), puts the narration in `<transcript>` tags and puts the question in `<question>` tags. No `document` block is sent. In this Anthropic Python SDK example, `narration` holds the narrated text:

```python
from anthropic import Anthropic

client = Anthropic()
question = "What percentage of q4 total revenue was the Segment business line?"
prompt = f"""You are an expert financial analyst analyzing a transcript of Twilio's earnings call.
Here is the transcript:
<transcript>
{narration}
</transcript>
Please answer the following question:
<question>
{question}
</question>"""
messages = [{"role": "user", "content": [{"type": "text", "text": prompt}]}]
response = client.messages.create(model="claude-sonnet-5-5", max_tokens=8192, messages=messages)
```

The Cookbook's sample output for this question was approximately 7%.